`lot_number` identifies the implicated material lot in the supplier-caused flag, the contract that `root-cause-capa` emits in the claude-for-manufacturing plugin. It is a string or null, and its absence degrades rather than blocks. Without it, `supplier-quote-request` widens the scope and says why it had to widen; it never narrows the scope.

```yaml
lot_number: LOT-77219
lot_number_verbatim: "77219"
```